**`onUserAudioStatusChanged` and silent audio**

`onUserAudioStatusChanged` is what the Zoom plugin's raw audio capture guide says to check for mute status when audio captured with the Zoom Video SDK on Windows turns out to be silent. The guide lists this problem among its common issues as "Audio is Silent". It attributes the silence to one of two situations: no one is speaking, or all participants are muted.